**Wrong credentials or wrong sign-in method? Mail sign-in failures in self-hosted Managed Agents**

Sign-in to the mail server can fail in two ways for a self-hosted Claude Managed Agents server. If the mail server has no sign-in method that the sender can use, enable `PLAIN` or `LOGIN` there; the log calls this case `the server offers no sign-in form this sender can use`. If the credentials are the problem, the log reads `the server answered 535`, and you repair the password or `mail.username`. Either way, the last step is restarting the Managed Agents server.